A school's tutoring app uses a scheduled agent to update lesson pages. Its emergency runbook has one line: cut Google Cloud access. The agent uses Claude Managed Agents (beta) on Claude Models on Google Cloud (Anthropic managed), where revoking that access stops neither a running session nor a scheduled deployment. The runbook needs these steps:

1. Send `user.interrupt` by itself.
2. Pause the deployment so no new scheduled run starts, or archive it to end the schedule permanently.
3. Rotate any possibly exposed key at the service that issued it.
4. If workflow runs are open, send a `user.message` asking the agent to stop them, because an interrupt ends no run.
5. Wait for the session to go `idle`, since a running session cannot be archived or deleted.
6. Archive the session to keep its history, or delete it permanently once the history is no longer needed.